**Deciding how much to test a new prompt**

Once the first draft of a Claude API prompt is done, the developer has to choose how thoroughly to check it. A single trial followed by acceptance is the lightest choice. A handful of trials with adjustments for one or two corner cases goes somewhat further. Scoring the prompt in an evaluation pipeline and revising it according to objective metrics is the most systematic and the most costly. These are the three typical paths that follow the writing of a prompt.